Next week an instructor runs a coding workshop where attendees build a trivia-question generator in Java. She wants every request to Claude to leave visible evidence in the projected terminal, without asking the room to install a dashboard.

The Anthropic Java SDK supports OpenTelemetry tracing, which records calls as spans. An exporter decides where spans end up, and `LoggingSpanExporter` is the one that prints each span to the console. It goes inside a `SimpleSpanProcessor`, which is then added to the tracer provider:

```java
var tracerProvider = SdkTracerProvider.builder()
    .addSpanProcessor(SimpleSpanProcessor.create(LoggingSpanExporter.create()))
    .build();
```

Building the provider is only the first step. She registers it through `OpenTelemetrySdk.builder()` with `.setTracerProvider(tracerProvider)` and `.buildAndRegisterGlobal()` before the first call that should be traced, and calls `tracerProvider.close()` when the demo program finishes.